Claude Desktop's telemetry can reach your observability stack by way of a Claude apps gateway: Desktop exports to an OTLP endpoint on the gateway, and the gateway passes those exports on to your configured destinations. The gateway hands Claude Desktop this endpoint, plus the identity attributes of the signed-in user, in the configuration served at `/user/bootstrap`. Two settings in `gateway.yaml` must both be present for that to happen: `listen.public_url` and `telemetry.forward_to`.